Cycle 1 of the build in Anthropic's StockPilot workshop deals with duplicated policy. Participants ask Claude Code where `LEGACY_PROMPT` duplicates `notify-templates/SKILL.md` and what policy lives in both places. The suggested decision is to swap to `SHORT_PROMPT` and enable the `notify-templates` and `weekly-report` skills. Verification uses task F3, batch low-stock alerts:

```bash
uv run evals --agent starter --task F3
```

Task R9 also flips, but it takes about 8 minutes and the workshop says to skip it.